Before looking for knock-on effects of an employee handbook edit, Claude has to pin down the edit itself: the part of the handbook being changed, the new wording, and the reason, whether a legal requirement, a policy decision or cleanup. It then reads the existing text and presents a comparison in which `-` marks old language and `+` marks new language:

```diff
- [old language]
+ [new language]
```

These are steps 1 and 2 of `handbook-updates`, a skill in Anthropic's employment-legal plugin.